**Q: How does the product-legal plugin record what counts as a launch blocker at my company and what is only a heads-up?**

It uses the Risk calibration part of its practice profile, the configuration file written by the cold-start-interview skill in Anthropic's claude-for-legal repository. The calibration is learned from your past launch reviews and defines what P0 (a blocker) versus FYI means at your company, in three tables:

- "Usually blocks" lists the pattern, why it blocks here and the resolution path.
- "Usually requires work but ships" lists the pattern, the work required and the typical timeline.
- "Usually FYI" lists the pattern, why it's fine here and a caveat.

The template's sample rows place children's data in the first table, new data collection in the second, and a new vendor already on the approved list in the third.